A C++ app that authenticates to Zoom's Windows Meeting SDK with a JSON Web Token (JWT) can be given a malformed token, can wait for a callback that never arrives, or can exit without releasing the SDK. Three habits address these cases: check the token's shape first, limit the wait and report progress during it, and run cleanup on failure paths as well as the success path. They are the three best practices in the authentication guide of the Zoom plugin for Claude (`anthropics/knowledge-work-plugins`), illustrated there by `ValidateJWT`, `WaitForAuthenticationWithProgress` and `Cleanup`.